**What sessions inherit from the host's `.claude.json`**

Account state and project history in the runner host's `.claude.json` don't carry into sessions of a Claude Code self-hosted environment (public beta for Team and Enterprise plans). The one key copied into each session's isolated config is `mcpServers`, captured when the runner starts. The file lives beside `~/.claude/`, not within it. To have the runner read the file from another directory, or to turn MCP seeding off by naming an empty one, set `SELF_HOSTED_RUNNER_HOST_CONFIG_DIR`.